An agricultural co-op's agent drafts seasonal crop reports, and its developer wants a stalled model response abandoned after two minutes of silence without cutting off long responses that are still arriving.

Self-hosted Claude Managed Agents separates these cases into two timeouts. `limits.stream_idle_timeout` (`CMA_LIMITS__STREAM_IDLE_TIMEOUT`, default `5m`) measures silence: when a model call's response delivers nothing for that long, the server gives up that attempt. `limits.model_call_timeout` (`CMA_LIMITS__MODEL_CALL_TIMEOUT`, default `20m`) measures the whole call, with retries included, and the server cancels the call when the time runs out.

The co-op sets `limits.stream_idle_timeout` to `2m` and leaves the overall limit alone. Time spent on failed attempts counts against the 20 minutes, because retries share that one allowance. Neither setting is `limits.event_stream_idle_timeout`, which governs a client's event stream and not the model's response.